Letting people log in to your product with Claude starts with picking a client type and creating an OAuth app in the Claude Console. Confidential clients then configure client authentication, a step that public clients skip. Writing the sign-in code, testing, and publishing complete the six steps. Expect that endpoints, parameters, and behavior may shift, and weigh that production use might not be appropriate, because signing in with Claude is prerelease software classed as a Beta Service.